**Q: I've always turned thinking on with type "enabled". I changed the model to Claude Sonnet 5.5 and now get a 400. Why?**

Claude Sonnet 5.5 is a model with preserved thinking (the feature that determines which earlier thinking blocks a model can use), and these models reject `thinking: {"type": "enabled"}` with a 400 error. Claude Opus 5.5 and Claude Haiku 5.5 are other examples. When you move a conversation to one of them, send the adaptive type in the request instead:

```json
{"thinking": {"type": "adaptive"}}
```

Leaving `thinking` out also gives adaptive thinking on these models. If some of your requests set `"disabled"` or `"between_tools"`, confirm that the new model accepts that thinking type before switching, since an unaccepted type causes a 400 error.